**MCP tool output schema: does the root have to be an object?**

Not in the TypeScript SDK reference implementation of SEP-2106, the Model Context Protocol (MCP) proposal created on 2026-01-06. There, `outputSchema`, the schema that a tool's structured result is validated against, can be any valid JSON Schema object. It may describe an array, a primitive, an object or a composition. Before the proposal, it was limited to `type: "object"` with only `properties` and `required`.

If the schema describes an array or primitive and the server returns one in `structuredContent` (the tool's structured result), SEP-2106 requires the server to also emit a `TextContent` block with the serialized JSON for older clients. The proposal is Final and preserved as a historical record, so check the current MCP specification for authoritative requirements.